**Telling an abort from a tool-reported error in Claude Code**

Failures arrive at Claude Code in two ways: a tool reports an error, or the failure comes through as an abort. A `PostToolUseFailure` hook can distinguish them with one optional boolean, set to true for the abort case. Cancellation is a separate matter, because cancelling a running tool bypasses `PostToolUseFailure` and leaves the interruption message in the tool result. The boolean to read is `is_interrupt`.